A fitness coaching app adopts Claude Sonnet 5.6 on Amazon Bedrock, which serves that model on the `bedrock-runtime` endpoint. Requests that reuse the long training guide now come back with a 400, and letting Claude find the right tool in a large catalog doesn't work through the Converse API.

Both symptoms come from limits of `bedrock-runtime` on features that are otherwise GA on all five platforms that serve Claude.

The 400 is caused by automatic prompt caching, which is requested with a top-level `cache_control`. This endpoint rejects the top-level field, so the app should remove it and set explicit cache breakpoints instead.

The catalog lookup is tool search. On `bedrock-runtime` it works through the InvokeModel API only, so those calls have to move off Converse.